Some support tickets leave the product partially usable yet break a core workflow, block time-sensitive work, hit multiple users or a key account, and offer no reasonable workaround. For these, the service-level (SLA) expectation is a first response inside 4 hours, active same-day investigation, and an update every 4 hours. The formal criteria read "Major feature broken, significant workflow blocked, many users affected, no workaround." That is the definition of P2, the High priority, in the ticket-triage skill of Anthropic's customer-support plugin.